Claude's Support team can unlink a phone number from a Claude account when that number has reached the maximum of three verified accounts. A user who knows the email addresses of those accounts logs in to one of them and contacts Support to ask for the unlinking. Once unlinked, the number can verify a different account. Entering another number that hasn't been used for verification yet is the alternative.